**Isn't the options class called `ClaudeCodeOptions`?**

*I built something on the Claude Code SDK a while back and I'm upgrading now. Examples use a different class name. What changed?*

That name belongs to the Claude Code SDK, meaning versions before 0.1.0. Version 0.1.0 of the Claude Agent SDK for Python brought breaking changes along with new features. `ClaudeCodeOptions` was renamed to `ClaudeAgentOptions`, system prompt configuration was merged, and settings control became explicit. Programmatic subagents and session forking were added as new features. Update the class name in upgraded code:

```python
from claude_agent_sdk import ClaudeAgentOptions

options = ClaudeAgentOptions(
    system_prompt="You are a helpful assistant",
    max_turns=1
)
```